**Do I have to rerun my Crustdata searches in Claude by hand to catch new results, or can it notify me somewhere?**

Rerunning by hand isn't the only option. The Crustdata plugin for Claude lets you set up watches, which send new matches to a destination. Three destinations are named in its Claude marketplace listing: a webhook, Slack or Google Chat. Apart from watches and its people, company and job data, the plugin can also search social posts, search the web and read web pages.